A credit team lead wants an AI agent that can look up recent news on a borrower, read its filed documents and run the numbers. He does not want his engineers to design that sequence from a blank page, and he knows the equity desk has asked for something similar.

Anthropic's Financial Analysis Solution (FAS), a foundation for building AI agents for financial services, includes Agentic Research Workflows. These are pre-configured patterns for three kinds of work: equity research, credit analysis and portfolio optimization. They combine web search, document analysis and quantitative modeling, which correspond to the lookup, reading and calculation that the team lead described. His engineers can start from the credit analysis pattern, while the equity desk can start from the equity research pattern in the same solution.